Anthropic's mcp-builder skill, a guide to creating MCP (Model Context Protocol) servers, advises balancing comprehensive API endpoint coverage with specialized workflow tools. Workflow tools can be more convenient for specific tasks, while comprehensive coverage gives agents the flexibility to compose operations. The skill notes that performance varies by client: some clients benefit from code execution that combines basic tools, and others work better with higher-level workflows. Its tiebreaker is "When uncertain, prioritize comprehensive API coverage."